When a POST to `/v1/organizations/spend_limit_increase_requests/{spend_limit_increase_request_id}/deny` in the Claude API's beta organization API fails with HTTP 403, the response body's `error.details.error_code` is the place to look for a specific code. Apart from the general HTTP errors shared by all methods, the Deny Spend Limit Increase Request endpoint has one such code with status 403: `sandbox_egress_restricted`.